**I heard MCP list results carry a TTL now. Are `list_changed` notifications going away?**

They stay. SEP-2549, the Model Context Protocol proposal created 2026-04-09, added `ttlMs` (a freshness time in milliseconds on results such as `tools/list`) as a supplement to server-push notifications like `notifications/tools/list_changed`, not as a replacement. The two serve different use cases. A notification invalidates a cached result immediately, which is valuable on long-lived connections. The TTL is optimized for stateless transports and for reducing unnecessary polling. A server may use both: the client avoids refetches while the TTL is active, and SHOULD re-fetch when a relevant notification arrives, regardless of remaining TTL. This describes the design as accepted; the current specification governs any later changes.